An office assistant at a veterinary clinic is constantly looking up addresses, adding new suppliers and clearing out old entries in a Fastmail address book. She wonders what Claude can do with those records. The Fastmail MCP server, available through the Claude marketplace, has four contact tools:

```
search_contacts
search_org_contacts
create_contact
delete_contact
```

Two of them search, one creates a contact and one deletes a contact. MCP, the standard the server uses, is an open standard for how AI clients talk to external data and tools. Fastmail gives "find my dentist's address in my contacts" as a sample request, and says that Claude, once pointed at the server, carries out such requests against the user's real Fastmail account.